A company's own financial trends are presented through three charts and one table. The charts show quarterly revenue with diluted EPS, gross and operating margin percentages, and year-over-year revenue growth in percent. The table breaks revenue down by business segment, with columns "Latest Q Rev ($M)", "% of Total" and "y/y Change". S&P Capital IQ is the stated source for each. In that order they are Figures 1 through 4 of the earnings-preview-beta report template in the S&P Global plugin.